Once a prospective client's statements are cleaned and consolidated, an advisor receives three documents, each saved as a separate markdown file in the working folder. The what-to-expect memo, labelled C, is written to `what-to-expect.md`. The analyst handoff, labelled B, goes to `analyst-handoff.md`, and the prospect summary, labelled A, goes to `prospect-summary.md`. Writing these files is Step 3 of prospect-intake, one of the skills in Claude for Financial Advisors, Anthropic's plugin for Claude Cowork.